**What order should I set up groups and custom roles in?**

*We're on Claude Enterprise and want each team's access controlled by group. Where do I start?*

Work through these six steps in order:

1. Create custom roles with the permissions you want in Organization settings > Roles.
2. Create groups in Organization settings > Groups, or sync them from your identity provider.
3. Assign the custom roles to the groups.
4. Add members to the right groups.
5. Set each member's organization role to Custom.
6. Enable, at the organization level, any features you want to control per group.

Once that's done, a member's effective permissions come from their group memberships and the custom roles assigned to those groups. Keep step 6 last: enabling a feature earlier leaves a brief window in which some members could reach it through their previous role.